A grants analyst leaves Claude Desktop open over a long weekend, expecting to pick up where she left off. On Tuesday the app shows a **Sign in again** button with the message **Your session has expired**. A colleague whose laptop was set up months ago opens his copy and lands on the sign-in screen.

Both devices run Claude Desktop connected to Claude for Government, and both symptoms have the same cause: the user's Claude for Government session has ended. The **Sign in again** button can also come with the message **Couldn't verify your sign-in**, which points to an ended session as well.

The fix in each case is for the user to sign in again. The analyst selects **Sign in again**, and her colleague signs in from the screen in front of him. Leaving Claude Desktop open did not by itself keep her session alive.